A procurement analyst at a health care organization is about to sign with a software vendor whose product would handle patient files. Before the contract moves, she asks legal for a quick privacy check.

The use-case-triage skill in the privacy-legal plugin of Anthropic's claude-for-legal repository asks early whether the processing touches protected health information held by a covered entity or business associate. According to the skill, such information falls under the HIPAA Privacy and Security Rules. It summarizes those rules in three points: substantive restrictions on use and disclosure, breach notification at 500+ records, and a BAA (business associate agreement) required for any vendor.

The last point bears directly on the analyst's vendor. If the overlay applies, the skill tells Claude to research and cite the specific provision before continuing the triage, and a lawyer reviews the resulting draft.